**Separating contractor payouts from the owner's payouts in Stripe**

Money leaving Stripe can go to a contractor or to the business's own bank, and only the first kind matters for a year-end 1099 list. The relevant pull is therefore transfers to external accounts, with payouts to the business's bank account left out. To check that a transfer paid for services, Claude is told to capture its description or metadata, along with the recipient name or ID and a yearly total per recipient. This procedure is set out in the tax-season-organizer skill of Anthropic's Small Business plugin.